`$ARGUMENTS` and `@$1` are two ways the simple example commands in the plugin-dev command-development skill (Anthropic's claude-plugins-official repository) bring user input into a Claude Code slash command. `/quick-fix` and `/research`, which take a free-text description, use `$ARGUMENTS`. `/explain` instead uses `@$1`, which combines the first positional argument, `$1`, with the @ syntax for file references. The opening line of each command body shows the difference:

```markdown
Quickly fix: $ARGUMENTS

Research best practices for: $ARGUMENTS

Explain @$1 in detail
```